# Managed settings in Claude Code

A team that uses Claude Code can standardize its setup by committing `.claude/settings.json`, which gives everyone who clones the repository the same permissions, hooks, and plugin settings. That file has limits: some of its contents wait until each teammate trusts the folder, and a few keys never take effect from a repository file. An organization has a separate tool, called managed settings. When an organization manages Claude Code, certain settings are decided for the user, and nothing in the user's own settings files changes them.

## Delivery

Managed settings most commonly arrive by one of three routes. The first is server-managed settings, which Claude Code fetches from the claude.ai admin console or from a self-hosted Claude apps gateway. The second is policy on the device, in the form of MDM or OS-level policies and `managed-settings.json` files in a system directory. The third is an embedding host, such as Claude Desktop, which supplies policy through the SDK `managedSettings` option.

## Finding the active source

Inside Claude Code, the `/status` command shows what applies. Its `Setting sources` line names the managed source in effect for you.

## The Cowork case

A Cowork session that runs on your own machine in the Claude Desktop app handles two of these routes differently. Claude Code in that session does not fetch server-managed settings from the claude.ai admin console. It does read policy deployed to the device, with one exception: it doesn't when the organization's Claude Desktop configuration sets `requireCoworkFullVmSandbox`.